# The field description as a home for unsupported constraints

A JSON schema can say more than Claude's structured outputs feature accepts. Structured outputs support only a subset of JSON Schema, and numeric bounds (`minimum`, `maximum`) and string length bounds (`minLength`, `maxLength`) are examples of keywords outside it. Most Claude SDK helpers handle such a schema by transforming it, and the field's description plays a central part in how they do so.

The transformation has four steps that shape the schema being sent. First, the helper strips the unsupported constraints. Second, it writes each stripped constraint into the description of the field it came from. Third, it sets `additionalProperties: false` on every object. Fourth, it filters string formats so that only those on the supported list remain. A fifth step follows only in helpers that validate responses: the response is checked against the original schema, with all of its constraints.

Consider an integer field declared with `minimum: 100`. In the schema that Claude receives, the field is a plain integer, and the text `{minimum: 100}` has been added to its description. The rule has changed form, from a schema keyword into descriptive text. Two versions of the schema now exist: the simplified one that was sent and the original one that the developer wrote. A helper that validates responses uses the original, so `minimum: 100` is still checked in the developer's code. A helper without response validation skips that step.

The Java SDK is an exception to this whole process. It performs no schema transformation, and its local schema validation, a check that runs in the SDK, rejects unsupported constraints instead of relocating them.